Rate limits and quotas for Claude on AWS are managed by either AWS or Anthropic, depending on the product. AWS manages them when Claude is a native AWS service with the Bedrock Console and AWS as inference data processor, which describes Claude in Amazon Bedrock. Anthropic manages them when charges flow through AWS Marketplace and work happens in the Claude Console at `platform.claude.com`, entered by way of the AWS Console. That second product is Claude Platform on AWS.